`read:project_tags`, `write:project_tags` and `read:analytics` are the scopes to consider for an Enterprise Admin API key used with Claude Enterprise project tags (beta):

* `read:project_tags` covers `GET` requests.
* `write:project_tags` covers `POST` requests.
* `read:analytics` is needed if you plan to get project IDs from the Analytics API.

Scopes can't be added to an Admin API key later, so include each one you need when the key is created.